**Questions and answers on special-purpose Google Drive API v3 endpoints**

The answers draw on the endpoint reference of the google-drive-api skill, in the google-drive plugin of anthropics/claude-tag-plugins.

**Which call identifies the current user and shows the storage quota?**
`GET /about` does both, and it also reports the supported import and export formats. A useful selection is `fields=user,storageQuota,exportFormats,importFormats`.

**Can a file ID exist before the file does?**
Yes. `GET /files/generateIds` allocates IDs in advance for create calls made later, and it accepts `count`, `space` and `type`.

**Is it possible to duplicate a Google Workspace file?**
`POST /files/{fileId}/copy` copies files, Workspace files included. The request body describes the copy and typically sets `name` and `parents[]`.

**How does an application hear about changes to one file?**
It subscribes through a push channel with `POST /files/{fileId}/watch`. The condition is a webhook that is publicly reachable.

**Where are a file's labels found?**
`GET /files/{fileId}/listLabels` returns the labels applied to that file.

**What does the POST download endpoint return?**
`POST /files/{fileId}/download` returns an `Operation` to poll, because it is a long-running-operation download and the newer of the download methods. It serves blobs and also exports Workspace files, with the params `mimeType` and `revisionId`. When a synchronous download is wanted, the skill's reference says to prefer `?alt=media` or `export`.